**What does `registration_pending` mean on a plugin upload, and is a plain 500 handled the same way?**

They call for different steps. In the Plugins API (Claude Enterprise organizations only), a `503` with `registration_pending` from `POST /v1/organizations/plugins` means that the plugin was created but its registration did not complete. Do not resend the create request. Take `details.plugin_id` from the error and upload the same files as a version of that plugin, using `POST /v1/organizations/plugins/{plugin_id}/versions`.

Any other `5xx`, a plain 500 included, leaves the outcome uncertain: the plugin might have been created. In that case, find out whether the upload was stored instead of assuming that it was lost.